**Giving a slow hook callback more time**

When a hook callback in the Claude Agent SDK takes too long, Claude Code cancels it, and its output is thrown away rather than applied. A callback that waits on a slow external service, for instance, can lose its decision this way. The remedy is to raise the allowed duration, which is expressed in seconds. That duration is configured per hook registration, through the `timeout` field of the `HookMatcher` that holds the callback.